Writing a runbook for colleagues, a site reliability engineer wants to stop anyone's terminal settings from sending the long-horizon coding agent demo to the wrong region.

In the archived `anthropics/riv2025-long-horizon-coding-agent-demo` repository, `make update-runtime-env` bakes an exported shell `AWS_REGION` into the agent runtime's environment, and a wrong value breaks Secrets Manager lookups. `LEARNINGS.md` says to always pass the region explicitly:

```bash
make update-runtime-env AWS_REGION=<REGION>
```

Alternatively, running `unset AWS_REGION` first lets the Makefile's `?=` default take effect.

The file lists a root fix as still needed. The Makefile should build the runtime environment variable block from `CF_REGION`, a non-exported internal variable, rather than from `$(AWS_REGION)`:

```makefile
"AWS_REGION": "$(CF_REGION)"
```

This isolates the runtime's `AWS_REGION` from the shell environment.